Task budgets (beta) give Claude Opus 5.6 a token count for a full agentic loop, so that the model knows how many tokens it has. A Messages API request can use one only if it carries the `task-budgets-2026-03-13` beta header. Trying the feature is among the recommended changes for code migrating to Claude Opus 5.6 from Claude Opus 4.8, Opus 4.7, Opus 4.6, Opus 4.5, or Opus 4.1.